A freight company has already committed to a yearly spend with its cloud provider. Its finance team wants the new shipment-summary tool, which will use Claude, to appear on the same invoice as everything else, and the engineers want to reuse the access controls they already run.

Cloud platform APIs answer that need. Claude can be reached through AWS, Google Cloud, or Microsoft Azure, integrated with the provider's billing and its IAM (identity and access management). Requests authenticate with that platform's own credentials. This route is best for existing cloud commitments, specific compliance requirements, and consolidated cloud billing.

There is a trade-off compared with the first-party Claude API. Which features are offered, and when they arrive, differs from one platform to another. The freight team should check its chosen platform's page for each feature the tool depends on before building on it.